The header `compact-2026-09-04` turns on on-demand compaction, a beta of the Claude Messages API in which the application chooses when Claude summarizes a conversation. No other beta header is listed as required for the feature. Send it on the request that asks for the summary, which includes this parameter:

```json
"compaction": {"type": "summarize"}
```

Claude answers with a single signed `compaction` block instead of a reply. Every later request that carries that block in `messages` needs the `compact-2026-09-04` header too.